**Q: We run with `prefix_mismatch_behavior` set to `"error"` so that lost reasoning never goes unnoticed. That covers our fallback from `claude-fable-5-1` to `claude-opus-5` too, right?**

It doesn't. On the Claude API, `"error"` makes edits loud: it concerns the prefix check, which verifies that the conversation before a replayed `thinking` block is unchanged. A fallback to another model goes through the model check, which asks whether the current model reads the producing model's blocks, and that check has no error setting.

Claude Opus 5 cannot read Claude Fable 5.1's blocks, so your fallback request drops them and, as of 2026-09-03, returns 200 even in `"error"` mode. To detect the loss, turn on the beta header and watch for `thinking_dropped` entries whose reason is `model_binding_mismatch`.